Oskar keeps the chat history for a home-renovation advice app tidy by storing only the sentences that users saw on screen. Everything else in Claude's reply gets thrown away before the next request.

That habit discards something useful. A Claude API reply comes in pieces called blocks. Text blocks contain the answer, and thinking blocks contain Claude's thinking before the answer. When the app sends the thinking blocks back with the next message, Claude can build on that thinking, for example when a homeowner follows up on a tiling plan.

The rule for Oskar is to save every block exactly as Claude sent it, even blocks that look empty. With Claude Opus 5.6, thinking blocks look empty by default while still containing the full thinking in encrypted form. Filtering down to the answer belongs in the display code, and the saved history stays complete.